The Claude Code Migration Kit, a set of prompts, templates and scripts for large-scale language migrations with Claude Code, defaults to structure-preserving migrations. The term means the same architecture and the same data structures, expressed in a new language. The kit takes this as its default because that is the case where the process is mechanical enough to template. A team that redesigns while it migrates is told to read the README's "If you're redesigning" guidance first, since parts of the kit change and one part becomes invalid.